An attorney uses Claude at home for trip planning and keeps personal notes in a file in her home directory. Setting up a work tool, she asks whether any of that will end up in its settings. For the privacy-legal plugin (anthropics/claude-for-legal), the cold-start-interview skill rules that out.

The skill tells Claude to populate the practice profile, the configuration the plugin works from, only from the user's typed answers and three seed documents: the privacy policy, the data processing agreement (DPA) template and a reference privacy impact assessment (PIA). Claude is told not to read `~/CLAUDE.md` or pull practice facts from ambient context, and the orientation says setup does not read personal Claude history or other conversations.

If she mentioned her company earlier in the same conversation, the skill has Claude ask before using it. Nothing personal enters the configuration unless she types or approves it.